A data engineer using Claude Code with an API key kicks off pipeline runs and comes back every twenty minutes or so. She wants one switch that keeps cached context alive longer for her chat and her subagents alike.

`ENABLE_PROMPT_CACHING_1H=1` does that. It makes Claude Code request the one-hour time to live (TTL) for the prompt cache in both request buckets, the main conversation and everything else.

```bash
export ENABLE_PROMPT_CACHING_1H=1
```

The variable overrides only the defaults. `FORCE_PROMPT_CACHING_5M=1`, a bucket's environment variable (such as `CLAUDE_CODE_PROMPT_CACHE_TTL`), a bucket's setting (such as `subagentPromptCacheTtl`), and a subagent's `cacheTtl` frontmatter value all take precedence. If she has `subagentPromptCacheTtl` set to `5m`, her subagents stay at five minutes and only the main conversation gets the hour. One-hour cache writes are charged at a higher rate than five-minute ones.